A platform engineer reviewing a teammate's transcription request notices that the storage keys appear only once, next to the location of the audio. She asks whether the place where transcripts are written needs its own keys too.

The batch submit example in the scribe skill of the partner-built Zoom plugin for Claude, in anthropics/knowledge-work-plugins, puts credentials in both places. The input object of the Zoom Scribe job, which names the S3 audio location, and the output object, which names the S3 transcripts location, each carry their own AWS credentials. Both use the same structure, an `auth` object containing an `aws` object with three fields:

```json
"auth": {
  "aws": {
    "access_key_id": "...",
    "secret_access_key": "...",
    "session_token": "..."
  }
}
```

To match the example, her teammate adds this block to output as well, filling in access_key_id, secret_access_key and session_token in both objects.